**Finishing verification of a grant setup**

Sign a grant or client assertion yourself, and the authorization server must reject it on the signature. Send the MCP server a working token after swapping two letters near its end, then a valid token meant for another audience, and each must get `401`. Review the configuration for the other checks as well. This work remains because only the `agent_id` check (`invalid_grant`) and the `scope` check (`invalid_scope`) on workload authorization grants, the JWTs from a self-hosted Claude Managed Agents deployment, are exercised by the operator's tests.